Setting up Firebase services, deploying resources and reaching crash data each have a ready-made prompt in Claude Code. For setup the prompt is `firebase:init`, for deployment it is `firebase:deploy`, and for crash data it is `crashlytics:connect`. These are built-in prompts of the Firebase plugin, the Google Firebase MCP integration in the Claude plugin marketplace.